Coaching flags in the Common Room plugin's manager-report skill are signals about a single rep's activity, and they are reserved for 1:1 prep. Each flag has to name the number behind it. The comparison is always between the rep and their own earlier weeks, never other reps or the team. The skill also has Claude state, one time, that the flags are "prompts for a conversation, not verdicts".